**Q: I ran my custom tool and have a string. What's the payload for handing it back to a Claude Managed Agents session?**

Send a `user.custom_tool_result` event whose `custom_tool_use_id` is the `id` of the `agent.custom_tool_use` event that you're answering. The output goes in a text block. With the Python SDK (Managed Agents is in beta):

```python
try:
    client.beta.sessions.events.send(
        session_id,
        events=[
            {
                "type": "user.custom_tool_result",
                "custom_tool_use_id": event.id,
                "content": [{"type": "text", "text": result}],
            },
        ],
    )
except anthropic.BadRequestError as error:
    print(f"Answer to {event.name} refused: {error.message}")
```

The `try` block matters. A result that arrives late can be refused, and the SDK raises `anthropic.BadRequestError` when that happens. Catching it around the send lets your event loop log the refusal and carry on.